Consider a Claude app that runs on Vertex AI and needs a model to act as judge of its outputs in an eval. The judge call is written with the Vertex AI client class and Vertex AI's model-ID format, like the rest of the runner's code. The same logic holds for an app on Foundry, Amazon Bedrock, Claude Platform on AWS or the first-party Anthropic API. The service an app calls Claude through is its provider, and eval code always follows the provider of the app under evaluation.